The month-end-prep skill, part of Anthropic's Small Business plugin in the knowledge-work-plugins repository, can draw on extra systems when it closes a month's books: ledgers, Shopify, Ramp, Expensify and payroll. Connecting them leaves the core of the close alone. The reconcile sequence stays as it is, and so do the P&L (profit and loss) narrative and the format of the close packet, the document the close produces. Duplicate detection and split-transaction handling also work the same way regardless of which of these systems are attached.